How to continue a paused advisor turn on the Claude API depends on one more beta feature. Ordinarily, a response from the beta advisor tool that ends in `stop_reason: "pause_turn"` is resumed by appending the assistant message unchanged and resending. A request that has Resumable Messages (beta) enabled follows a different route, and continuing it with the feature on but without a token risks a 400 error. In that setup the paused response is continued with its resumption token.